`client.beta.sessions.resources.list()` is the Python SDK wrapper for `GET /v1/sessions/{session_id}/resources` in Claude Managed Agents (beta). Given a session ID, it returns every resource on that session, such as mounted files. The entries sit in `.data`, and each one exposes an `id` and a `type`. On the command line, the equivalent is `ant beta:sessions:resources list`.

```python
listed = client.beta.sessions.resources.list(session.id)
for entry in listed.data:
    print(entry.id, entry.type)
```